A developer at a recipe-app platform finishes building the workspace for customer traffic and reaches for her usual habit of firing off a few trial prompts. Her company is approved to offer Enterprise Frontier Safeguards (EFS) to customers on Claude Platform, but it has no approved user profile yet.

The trial prompts should wait. In this setup, test requests come only after Anthropic has approved the company's first user profile. Two paths lead to that approval:

* Onboard the first customer.
* Use a single user profile that covers the whole application.

For the second path, the Claude Console can request the approval, so the EFS workspace should be created in the Console and not through the Admin API. Once Anthropic approves the profile, she can send her test requests.